**Q: I committed `attributionProjectPolicy` to our repo's `.claude/settings.json` and Claude Code acts like it isn't there. Bug?**

That behavior is intended. `attributionProjectPolicy`, which sets an organization's default claude.ai Project for usage reports, works only in managed settings, the ones your organization deploys. Claude Code ignores it in user settings (`~/.claude/settings.json`), project settings (`.claude/settings.json`), local settings (`.claude/settings.local.json`), and the `--settings` flag. On Windows, it also ignores the key in the user-writable HKCU registry.

Have an administrator deploy the key through managed settings. If you only want a Project for one repository, use `attributionProject` instead, which can go in any settings file. From a repository's files, it requires trusting the folder. Both keys need Claude Code v2.1.305 or later.